The `create` method under `client.beta.organization.external_storage` in the Anthropic Python SDK registers a Google Cloud Storage bucket for Enterprise Frontier Safeguards (beta) customer-owned storage through the Admin API. It takes a `display_name` and a `provider_config`, and returns the External Storage, which is Anthropic's record of the bucket.

```python
import anthropic

client = anthropic.Anthropic()

storage = client.beta.organization.external_storage.create(
    display_name="Claude retention",
    provider_config={
        "type": "gcp",
        "project_number": "123456789012",
        "bucket_name": "acme-claude-retention",
        "region": "us-east5",
    },
)

print(f"id: {storage.id}")
print(f"status: {storage.status.type}")
```